**Catalog jobs that broke overnight**

An online bookshop tags cover art by passing image links to Claude's Messages API. One morning live calls fail with `organization_media_urls_disabled`, and the nightly message batch returns `errored` for every request containing a link.

That code means an organization admin turned off **Allow images and PDFs by URL** on the Claude Console's **Capabilities** page. Any request holding an image or PDF with a `url` source then fails, and in a batch each such request errors. Base64 and Files API `file_id` sources are unaffected, so the developer embeds the covers instead. In Python, with `cover_data` holding the base64 string:

```python
image_block = {
    "type": "image",
    "source": {
        "type": "base64",
        "media_type": "image/png",
        "data": cover_data,
    },
}
```

This setting is offered only on the Claude API, Claude Platform on AWS, and Claude Models on Google Cloud (Anthropic managed).